Skills package task-specific instructions for Claude API agents as folders, each containing a `SKILL.md` file. By default, the skill's description is what sits in context. The full file is read by Claude when the task calls for it, so an agent can carry instructions for many kinds of work without keeping their complete text in context.